One way to test a bulk-review tool's clause extraction without rereading everything is to draw a random percentage of the flagged documents and compare each real clause with what the tool extracted. The batch passes when the error rate is low, and errors lead to a wider sample. For output from Luminance, Kira or a similar tool, Anthropic's corporate-legal plugin in the `claude-for-legal` repository prescribes this method as the "Spot-check X%" trust level of its `ai-tool-handoff` skill.